Campaign-plan, a skill in Anthropic's marketing plugin that generates campaign briefs, sets production time benchmarks for larger assets. It allows 5-7 business days for a landing page, broken into copy, design, development and QA. Video content gets 2-4 weeks for script, production and editing. An ebook or whitepaper also gets 2-4 weeks, covering outline, draft, design and review. The plugin is published in the anthropics/knowledge-work-plugins repository on GitHub.